**Fixing an MCP tool name over 128 characters**

An MCP tool name over 128 characters keeps the tool from being sent to Claude in Claude Code, and the fix depends on who controls the name. A server's maintainer can shorten the tool's name. For a server in your own MCP configuration, rename the server, such as `db` in place of `analytics-database`, then update whatever uses the old name, including permission rules and hook matchers. For a server bundled by a plugin, the full name also includes the plugin name, so ask the plugin's maintainer to shorten the server or tool name.